Paying for fresh Claude API calls just to learn a project's current cost is the second choice, not the first. Records that already exist, whether Anthropic's usage and cost reports or token counts the application has logged, can often give an honest number for nothing. Only after that free route comes the paid one: running an eval or replaying real requests, with the user's approval. The number obtained either way is the baseline cost per task in the `/claude-api cost-optimize` workflow.